**I've pinned the version tag for the Claude Managed Agents sandbox images in our cluster. That guarantees we get the released images, doesn't it?**

A tag doesn't guarantee it, because a registry tag can be moved, while a digest cannot. To pull exactly the images that a `sandboxes-vX.Y.Z` release names, set the two digests in the Helm chart for self-hosted Claude Managed Agents sandboxes. The `cma-dispatcher` digest goes in `image.dispatcherDigest`, and the `cma-sandbox` digest goes in `image.sandboxDigest`.

You can find the digests in two places: the release notes and the release's `sandboxes_X.Y.Z_checksums.txt` file. If your cluster admits images by policy, it can allow exactly those two digests.